**When a dynamic workflow is worth it**

A Claude Code dynamic workflow, where Claude writes a JavaScript script that coordinates many subagents, is worth choosing over a single agent or ordinary subagents in three situations:

- The task outgrows one context window.
- Verification has to be enforced by structure.
- The orchestration itself is worth keeping.

The price is paid in tokens, since the many subagents of a workflow use substantially more than a single-agent session.